**Comparing the tool groups of the Monk MCP server**

The Monk MCP server is a plugin for working with the Monk Finance Platform. It is listed in the Claude plugin marketplace (claude.com/marketplace/plugins/monk) and can be added to Claude from that page. Its listing names ten tools, and sorting them by the subject in each name produces two main groups and one tool that stands apart.

| Group | Count | Tools |
|---|---|---|
| Customers | 5 | `get_customer`, `list_customers`, `list_customer_balances`, `get_customer_activity`, `get_customer_by_stripe_id` |
| Invoices and conversations | 4 | `get_invoice`, `list_invoices`, `get_invoice_conversation`, `list_ar_conversations` |
| Organizations | 1 | `list_organizations` |

Customers form the larger group. Three of its five tools start with `get_`, namely `get_customer`, `get_customer_activity` and `get_customer_by_stripe_id`, while `list_customers` and `list_customer_balances` start with `list_`.

The invoice and conversation group divides evenly. Two tools are named for invoices themselves, `get_invoice` and `list_invoices`. The other two are named for conversations, `get_invoice_conversation` and `list_ar_conversations`.

One pattern repeats across both groups: a singular `get_` tool has a plural `list_` counterpart, as with `get_customer` and `list_customers`, or `get_invoice` and `list_invoices`. Organizations break that pattern, because `list_organizations` is the only tool in Monk's list with that subject. Adding five customer tools, four invoice and conversation tools and `list_organizations` accounts for all ten.